**Telling Get Bundle Target's 403 errors apart**

The status line alone cannot distinguish `api_key_scope_missing` from `claude_tag_writes_not_enabled`, since the Claude API's beta Claude Tag endpoint Get Bundle Target sends both with HTTP status 403. The distinguishing code sits in the response body, nested under `error` and then `details`. A client that needs the specific code reads the field `error.details.error_code`.